**Q: Calling `client.beta.user_profiles.eligibility_lists.list` in Python gives me a 404. I assumed every platform account gets this list. Is something broken?**

Not every platform gets it. This Claude API request (beta `platform-efs-attestation-2026-11-05`) finds versions of the zero data retention (ZDR) eligibility list. If Anthropic told you that your end customers apply to Anthropic directly, you don't receive the list, and the 404 is the expected result.

Otherwise, verify two things: that your company accepted the Platform Zero Data Retention terms, and that your credential belongs to the organization serving your end customers. Access may take a few minutes to arrive, so allow for that delay.

Take it to your Anthropic account team if the 404 persists. Do the same if the request succeeds but the `data` list comes back empty.